**I'm new to Claude Code at work and I see "Org default" when I open /model. What does that mean?**

"Org default" is the default model that an admin on your Claude Enterprise plan has set as the model new conversations start with. In Claude Code, the admin's choice shows up in `/model` as either "Org default" or "Role default", and it appears that way for anyone who hasn't picked a model themselves. Enterprise admins can set this starting model across chat, Cowork, and Claude Code, so that routine work doesn't default to the most expensive option. Anthropic announced the setting in the Claude changelog on July 1, 2026, in the same entry as model entitlements, a beta feature for controlling which models and effort levels users can use.